**Two billing scope names in one company's apps**

A maker of podcast-editing software lets studios pay for Claude usage through their own Claude organization. While comparing its long-running registration with one made last week, a developer notices that only the long-running one lists `org:billing_attribution` and suspects a typo.

It isn't a typo. The company uses Linked billing, a beta feature of Claude Platform on the Claude API, where a product is registered as an OAuth app in the Claude Console. The scope `org:billing_attribution` is deprecated, and an app can still have it if the app was created before `billing:attribution` existed. A studio that approved only the deprecated scope has no token of its own. Before tidying up, the developer should know that removing `org:billing_attribution` on the app's **Permissions** tab is final.